A creative-writing community offers an AI co-author. When a moderator asks what a suspicious account typed last week, the developer has only scattered print statements to go on. The site calls Claude Models on Google Cloud (Google managed), the offering that Google operates as part of Agent Platform.

Agent Platform's request-response logging service is the way to log prompts and completions on this offering. Anthropic recommends keeping at least the last 30 days of logs, which help in understanding activity and investigating possible misuse. With that window in place, last week's conversation would be on record.

Turning on the logging service doesn't give Google or Anthropic any access to the content. It is distinct from data sharing, a separate setting for Claude Opus 5.6 that does give Anthropic access to prompts to that model and its responses.